# Two engineers discuss deferred tools, prompt caching and strict mode

*Priya and Tomás are extending a travel-booking agent built on the Claude API.*

**Priya:** We have far more tools than any one conversation uses. I'd like to load them on demand, but modifying tool definitions invalidates the whole prompt cache.

**Tomás:** It does if we edit the definitions. Marking a tool with `defer_loading` is different, because a deferred tool is left out of the system-prompt prefix from the start.

**Priya:** Then how does its definition ever reach the model?

**Tomás:** Through tool search. Once the model discovers a deferred tool, the definition is appended inline to the conversation history as a `tool_reference` block. Nothing in the prefix is modified, so caching is preserved.

**Priya:** So we'd begin with, say, flight search and hotel search always loaded, with a `cache_control` breakpoint to cache them.

**Tomás:** Right. Seat selection, baggage and the rest stay deferred. They are discovered as the conversation calls for them, and we keep the same cache hit on every turn.

**Priya:** We also use strict mode, which constructs a grammar from the tools. Does that grammar change each time another tool is discovered?

**Tomás:** On Claude 5.5 and earlier models, it doesn't. There, `defer_loading` and grammar construction are independent. The grammar is built from the full list of tools, deferred ones included, so grammar caching holds up while tools load dynamically.

**Priya:** That guarantee is tied to those models?

**Tomás:** Yes, it applies to Claude 5.5 and earlier. I'll note that condition beside the model setting in our configuration.